# Comparison: four situations handled differently after Claude Code 2.1.0 and 2.1.2

Several changes to Claude Code, Anthropic's agentic coding tool, removed a point where a session had to restart, reconnect, stop or lose data. The table sets each new behavior beside the thing it replaced or avoided.

| Situation | Version | New behavior | Replaced or avoided |
|---|---|---|---|
| A skill is created or modified in `~/.claude/skills` or `.claude/skills` | 2.1.0 | The skill is available immediately (hot-reload) | Restarting the session |
| An MCP server's tools, prompts or resources change | 2.1.0 | The server updates them dynamically through `list_changed` notifications | Reconnecting |
| A response hits the output token limit | 2.1.0 | Claude continues automatically | An error message |
| A bash command or tool returns a large output | 2.1.2 | The output is saved to disk and Claude can read all of it | Truncation |

The first two rows concern capabilities that change in the middle of a session. Skills are watched in their directories, while MCP servers, which supply tools, prompts and resources, announce their own changes. Version 2.1.0 also made skills from `/skills/` directories show in the slash command menu by default, unless the frontmatter sets `user-invocable: false`.

The last two rows concern size limits, one on what Claude writes and one on what it reads. For large tool outputs, 2.1.2 provided full access via file references.

A related 2.1.0 change applied to subagents, which run through the Task tool. After a permission denial they keep working, which lets them try alternative approaches.